**Q: Finance assumes the newer Claude Fable model is the pricier one per token. Can someone confirm before I send the forecast?**

That assumption is backwards. Claude Fable 5.2's list prices are below Claude Fable 5.1's launch prices in all five categories, in USD per million tokens:

| Category | Claude Fable 5.2 (list) | Claude Fable 5.1 (launch) |
| --- | --- | --- |
| Input | $8 | $10 |
| 5-minute cache write | $10 | $12.50 |
| 1-hour cache write | $16 | $20 |
| Cache read | $0.20 | $0.25 |
| Output | $40 | $50 |

A cache write stores a prompt prefix in the prompt cache, and a cache read reuses it. The cache read figures belong to these two models only, since that price differs by model.